Declaring the provider once at the top of a configuration isn't enough when other modules use Anthropic resources or data sources too. Any such module that doesn't name the Anthropic Terraform provider's source makes Terraform look for `hashicorp/anthropic`, which causes `terraform init` to fail. The fix goes in that module's own `required_providers` block, where you set:

```hcl
source = "anthropics/anthropic"
```